**Telling Anthropic organization IDs apart at a glance**

An administrator looking at a list of mixed identifiers can sort them by their first characters before passing them to the Claude Admin API. A member, such as the one dropped by `users.remove(...)`, has an ID starting with `user_`. An API key edited through `api_keys.update(...)` has one starting with `apikey_`. A workspace, whose rate limit report comes from `workspaces.rate_limits.list(...)`, has one starting with `wrkspc_`. All three Python SDK methods live under `client.beta.organization` and take the ID as their first argument.